**Why a valid model ID may still be out of reach**

Knowing a base ID such as `anthropic.claude-mythos-5-1` or `anthropic.claude-mythos-5-2` does not make the model callable on Amazon Bedrock. These two are offered only to organizations that have been verified through Anthropic's verification programs, of which the Cyber Verification Program is an example. The restriction covers both Claude Mythos models on Bedrock: Claude Mythos 5.1 and Claude Mythos 5.2.